Developers who build a Zoom Meeting SDK integration on Electron should expect it to be sensitive to dependency drift, the shifting of the runtime, toolchain and packages beneath it. That warning comes from the partner-built Zoom plugin, a Claude plugin for planning, building and debugging Zoom integrations in the GitHub repository anthropics/knowledge-work-plugins. It appears on a troubleshooting page titled Version Drift, found at `skills/meeting-sdk/electron/troubleshooting/version-drift.md` inside the plugin's directory.